Every Monday, Priya, a sales operations analyst, needs to pull the firm's business accounts out of HubSpot with their names and linked people, then add any new accounts from a trade show.

The hubspot-api reference in Anthropic's claude-tag-plugins repository gives two HubSpot CRM API calls on the same path. `GET /crm/v3/objects/{type}` lists records. Its params are `limit` (at most 100), `after`, `properties` (comma-separated), `propertiesWithHistory`, `associations` (comma-separated object types) and `archived`. Priya cannot ask for more than 100 records in one list call.

```
GET /crm/v3/objects/companies?limit=100&properties=name,domain&associations=contacts
```

Creating a record uses `POST /crm/v3/objects/{type}` with the body `{properties, associations?}`, where the question mark shows that `associations` is optional.

```
POST /crm/v3/objects/companies
{"properties": {"name": "Example Co", "domain": "example.com"}}
```